**Can Claude control a desktop or a browser when I call it through Amazon Bedrock?**

*Asked by a developer new to Bedrock:* I'd like Claude to operate a computer screen and a web browser from my Bedrock app. Is that possible, and how do I switch it on?

**Answer:** Yes, on select Claude models. Amazon Bedrock's `bedrock-runtime` endpoint offers the computer use toolset and the browser use toolset through the InvokeModel API. To enable one, put an entry in the request's `tools` array whose type is `computer_toolset_20260801` for computer use or `browser_toolset_20260801` for browser use. The two toolsets share one list of supported models, so a model that accepts one accepts the other. You can find that list under Amazon Bedrock (`bedrock-runtime`) in the browser use tool's Availability information.